**camelCase field names in Claude Code subagent frontmatter**

Frontmatter field names of more than one word in a Claude Code subagent file are written in camelCase, as in `maxTurns` and `disallowedTools`. The spelling must match exactly. Claude Code ignores any field it doesn't recognize and reports no error when it does so, which means a typo in a field name silently leaves that setting unapplied.